A city's recycling-guide chatbot on Claude Fable 5.2 drops photos from old turns once a conversation passes a size cap, and its requests fail. A colleague suggests that calling the model through Google Cloud would make the problem go away.

It would not. The failure comes from the preserved-thinking check, which requires replayed `thinking` blocks to match the system prompt, tools and messages that produced them. Amazon Bedrock, Claude Platform on AWS, Google Cloud and Microsoft Foundry all run it, so the photo removal needs fixing wherever the bot is hosted.

The controls for testing, meaning the preserved-thinking header and the field taking `drop_block` or `error`, may not be offered after the move. Platforms that offer these betas use the same names, but each beta's own page lists its platforms. For an unlisted platform, read that platform's documentation before planning on the controls.